Version numbers for the Anthropic Terraform provider generally follow the conventions of Semantic Versioning 2.0.0, with two cautions. A minor version can include some backward-incompatible changes. The provider is also in beta, so resource types and their arguments can change in ways that require you to update your configuration. Commit your Terraform lock file, so that you choose when to take a new release.